Pattern 3 in the Zoom plugin's guide "Retrieve Meeting Details and Subscribe to Events" covers client-side SDK events. Its skills are `zoom-rest-api` → `zoom-meeting-sdk`, so the REST API skill leads into the Meeting SDK skill of this partner-built Claude plugin. The guide gives two uses for the pattern: in-meeting participant events and real-time UI updates.